**Decision Guide: Which Change Does Your Plugin Need?**

The README of Anthropic's anthropics/knowledge-work-plugins repository offers four routes for making its Claude Cowork and Claude Code plugins your own: swapping connectors, adding company context, adjusting workflows and building new plugins. A connector is a link from Claude to an external tool through an MCP server, and a skill is a file of expertise and workflow steps that Claude uses automatically when relevant. The right route depends on what does not fit.

| Situation | Route | What to do |
|---|---|---|
| The plugin connects to tools your company does not use | Swap connectors | Edit `.mcp.json` so it points at your specific tool stack |
| The plugin lacks knowledge of your organization | Add company context | Add that knowledge to the skill files |
| The steps follow a textbook and your team works differently | Adjust workflows | Modify the skill instructions to match what your team actually does |
| No plugin covers the role or workflow yet | Build new plugins | Use `cowork-plugin-management` or follow the standard structure |

For the last case, `cowork-plugin-management` is one of the repository's 11 plugins, and its job is to create new plugins or customize existing ones. The alternative is to lay out the files yourself in the structure that every plugin follows: a manifest at `.claude-plugin/plugin.json`, tool connections in `.mcp.json`, slash commands in `commands/` and domain knowledge in `skills/`.

A separate decision arises if you want to publish what you built. A pull request to the repository is the wrong channel, because pull requests there are not actively maintained. Submit the plugin at claude.ai/directory/manage instead.